The Java SDK that Anthropic publishes gives Java applications access to the Claude API, and it needs Java 8 or a later release to run. Requests are put together with the builder pattern: a chain that opens with `builder()`, sets each value through a named method, and closes with `build()`. Operations can run synchronously or asynchronously. The Java 8 floor describes the core library. The client-side MCP helpers, a separate add-on named `anthropic-java-mcp`, have a Java version requirement of their own.